**Questions and answers about Harness Loop by Thinh Le**

*What is Harness Loop?*
It is a plugin in the Claude plugin marketplace. The listing describes it as a portable process for AI coding agents, running through UI design, technical design, write, review and verify.

*How much does the plugin include?*
There are ten components in two groups: five stage skills and five role agents.

*Who is behind it, and what does the Verified tier mean?*
Thinh Le made the plugin and holds the Verified developer tier. A Verified plugin is one whose developer has had their identity verified by Anthropic.

*When does the writing stage begin?*
The harness-write skill, stage 3 of the loop, is used when implementing slices from a technical design that has been settled. Technical design is stage 2, directly before it.

*What does the code get built against?*
The harness-write skill builds against the recorded contracts. Exact contracts are among the things that the architect agent, owner of stage 2, settles before implementation, alongside architecture, failure modes and acceptance criteria written as checks.

*Does stage 3 build one area at a time?*
No. It uses one builder per area, and the builders work in parallel.

*Is anything recorded during writing?*
Yes. Besides building to the contracts recorded earlier, harness-write records the as-built contract.